An algebraist sees that a worker has just proved the last open lemma of her run, though no single answer contains the entire theorem. She asks whether that counts as finished. Under the rules that the math-proof plugin's siege skill (`/math-proof:siege`) applies from round ESC_ROUND on, it can. A result file that proves last round's missing statement exactly as stated, when the chain of derivation needs nothing further, is a complete proof of the goal. The judge records the [GOAL] line as PROVED, or REFUTED for a disproof, citing by number the entries the chain uses and naming the new proof's locator. The verify queries then carry the whole chain: the cited entries' arguments and the new proof, each spliced from its answer file and joined by last round's derivation.